Every request from a recipe assistant sends the same long cookbook as its system prompt, yet the bill has not dropped since the team enabled prompt caching on the Claude API. Their Python logs show `response.usage.cache_read_input_tokens`, the count of tokens served from cache, at zero call after call.

Zero reads across repeated requests that should share an identical prefix point to a silent invalidator: something changes the prefix without anyone noticing. Caching is a prefix match, so one changed byte invalidates everything after it. The usual suspects are worth checking one by one:

- `datetime.now()` inserted in the system prompt
- a UUID in the system prompt
- `json.dumps()` output that is not sorted
- a set of tools that varies between requests

If the cookbook prompt opens with a timestamp, that line alone explains the missing hits.